**Do I write the redirect URI with or without the ending slash for the self-hosted Claude Managed Agents console? And is CORS involved?**

With the slash, and yes. Both changes go on the identity provider application that you registered for the terminal login. For a server at `https://cma.example.com`:

- Add `https://cma.example.com/` as a second redirect URI. This is the server's HTTPS address plus a trailing slash.
- Allow the origin `https://cma.example.com` for cross-origin (CORS) requests. The origin is written without the slash.

Substitute your own hostname. An administrator makes these changes once, as the last step of setting up sign-in for the console, the webpage that the server serves at its API address.